**Questions and answers: retiring EFS storage without cutting off stored data**

Enterprise Frontier Safeguards (EFS, in beta, labeled Preview by Google Cloud) keeps retained prompts and responses in a Cloud Storage bucket with an encryption key. These answers are for platforms that offer EFS to their end customers on Claude Models on Google Cloud (Google managed).

**Can the old bucket be deleted once its replacement is saved?**
No. Anthropic still needs the old bucket for the data already in it, so the platform keeps it working until it expires.

**What has to be finished before a bucket swap begins?**
The bucket's open Safety Cases. A Safety Case is the record that appears when automated review finds possible misuse. The platform responds to each open one and waits for it to close.

**What follows once the cases are closed?**
Three more steps, in order. The platform adds a second module block and output to `main.tf` under new names and runs the Terraform commands again. Next it sets up notifications for the new bucket. Last, it signs in as an admin and saves the new bucket.

**Is changing the encryption key a different procedure?**
It is shorter: create another key, then save it in the same way as a new bucket. The previous key stays working until it expires, again because stored data depends on it.

**Does the obligation disappear if an end customer holds the key and bucket?**
It falls on whoever holds them. A customer-held key or bucket is managed through the data controls API, which is also in beta. After one is replaced, removed, or turned off through that API, its holder must keep it working in Google Cloud, since Anthropic needs it for what was stored earlier.